**Our application has common error handling written against `httpx` exception types, used by both our Claude code and our other HTTP calls. Import edits or the global alias for `anthropic` Python SDK 1.x?**

Choose the alias. SDK 1.x runs on `httpx2`, the maintained fork of `httpx`. When an application shares clients, transports or exception types between the SDK and its other `httpx` code, `httpx2.alias_httpx()` is preferred over per-module import edits. It makes `import httpx` and `import httpcore` resolve to `httpx2` and `httpcore2` across the process, so both sides use one set of classes.

```python
# top of the application's entry point
import httpx2

httpx2.alias_httpx()
```

Run it before anything imports `httpx` or `httpcore`, since a late call raises `RuntimeError`. This advice holds because you have an application; a library should edit its imports instead.